An electronics retailer writes its backend in a language that has no Claude SDK, calling the API over plain HTTP. It wants declined product-support questions retried on another model without building a retry loop, and it also runs an agent on Managed Agents.

Server-side fallback suits the HTTP service: the API does the retry within one call when the request includes `fallbacks`. The feature is in beta, on select models such as Claude Sonnet 5.6 and Claude Opus 5.6, and only on the Messages API. It is offered on the Claude API and on Claude Models on Google Cloud (Anthropic managed). Each request needs one of two beta header values, `server-side-fallback-2026-07-01` or `server-side-fallback-2026-06-01`.

Managed Agents doesn't have the feature, so the retailer's agent must handle a refused turn another way. Where a model or platform isn't supported, client-side fallback, in which the SDK retries, is the alternative.